**Q: I'm auditing some older Go services. Which anthropic-sdk-go versions introduced Opus 4.7, Opus 4.8 and Sonnet 5?**

The Anthropic Go SDK added them in three separate releases:

- Version 1.37.0 (2026-04-16) added `claude-opus-4-7`, along with token budgets and `user_profiles`.
- Version 1.46.0 (2026-05-28) added `claude-opus-4-8`, along with mid-conversation system blocks and `usage.output_tokens_details`.
- Version 1.54.0 (2026-06-30) added `claude-sonnet-5`.

For your audit, a service pinned below 1.46.0 predates SDK support for Claude Opus 4.8, mid-conversation system blocks and `usage.output_tokens_details`. A service on 1.54.0 or later covers all three models.